**We want something cheaper than Opus. Do we lose context length by dropping to Sonnet or Haiku, and how do they differ?**

You keep the same limits. Claude Sonnet 5.6 and Claude Haiku 5.5 both have a 1M-token context window and 128K max output on the synchronous Messages API, and both default to `medium` effort on the Claude API. They differ in these ways:

| | Claude Sonnet 5.6 | Claude Haiku 5.5 |
| :-- | :-- | :-- |
| Input / output per million tokens | $2 / $10 | From $0.10 / $0.50 |
| Thinking | Adaptive (always on) | Adaptive |
| Reliable knowledge cutoff | Oct 2026 | Jun 2026 |

Adaptive thinking lets the model decide how much to think, steered by effort. The Claude Haiku 5.5 figures are starting prices.